**Q: Where do I turn a disabled Compliance API key back on? I assumed every key lives in the Claude Console.**

The location depends on the kind of key:

- **Compliance Access Key** (`sk-ant-api01-...`): use the API settings page in claude.ai, found as **API** under **Organization settings**.
- **Console Admin API key** (`sk-ant-admin01-...`): use the Admin keys page in the Claude Console, at `platform.claude.com/keys/admin-keys`.
- **A key that works across all organizations**, when your parent organization is enrolled in Centralized Management: a parent organization owner re-enables it on the API keys page of admin.claude.com.

Re-enabling fixes the 401 message `API key has been deactivated.` only if the key was disabled. A deleted key cannot be brought back and has to be replaced with a new one.